`"disabled"` and `"between_tools"` are the two `thinking.type` values that turn off thinking, Claude's reasoning before an answer, in the Messages API. They are not interchangeable. Any given model takes one of them or takes neither: Claude Haiku 5.5 accepts the first, and Claude Sonnet 5.5 uses the second. Once either value is set, `type` must be the only field in the `thinking` object, as in this Python SDK argument:

```python
thinking={"type": "disabled"}
```